The `data-consolidate` skill is part of Claude for Manufacturing, an Anthropic plugin kept in the `anthropics/claude-plugins-official` GitHub repository. It joins a plant's scheduled exports and connector data into one working dataset. From the ERP it covers items, sales orders, production work orders, purchase orders, inventory, routings and closed-job operation actuals. From the CMMS, the maintenance system, it covers assets and maintenance work orders. It also takes in the MES, historian, quality and planning files that land in the Microsoft 365 export folder.